Engineers on Kwame's mobile team often diagnose a crash in Slack, agree on who will fix it, and then nobody creates the work item. Kwame has been keeping a sticky note of threads to re-enter into Jira on Fridays.

Claude Tag can file the Slack thread as a ticket, provided that the channel has an issue-tracking connection such as Linear, Jira or Asana. In the thread where the crash was discussed, Kwame posts:

```text
@Claude file this thread as a ticket, assign it to the owner we discussed above, and post the link here.
```

The prompt asks for three things: the ticket, the assignment taken from the conversation, and the link back in the thread. To confirm that the connection exists, Kwame can ask `@Claude what can you access from this channel?`, and an admin can add it if it is missing.